**Registry-only and `https` rules for Claude Code plugin dependencies**

Claude Code's automatic plugin dependency install accepts registry packages only. Every dependency must be a registry package that the lockfile pins to an exact version, and a plugin with a git, GitHub, folder, workspace, or linked dependency gets no install. A second rule covers download links in the lockfile: each must use `https`, unless it points at the installing user's own default npm registry.